The Grafana Cloud plugin for Claude lists tools for dashboards and for annotations on its Claude marketplace page. The dashboard tools include `get_dashboard_by_uid`, `get_dashboard_panel_queries`, `get_dashboard_property`, `get_dashboard_summary`, and `create_folder`. For annotations, the plugin lists three tools: `create_annotation`, `get_annotations`, and `get_annotation_tags`. Acting on dashboards is one of the uses that the listing gives for the plugin.